**Q: I'm new to administering Claude Enterprise. My understanding is that once we block our Microsoft Purview labels in Claude, we can relax our own permissions on those files, since Claude will never read them. Have I got that right?**

No. Anthropic describes Claude's sensitivity label blocking as "a best-effort filter that depends on the labels Microsoft reports." The feature keeps Claude from reading files and email that carry the Microsoft Purview sensitivity labels your organization blocks, but not all files or surfaces are covered. For that reason Anthropic says the setting shouldn't replace your organization's own access controls, so keep your permissions as they are. The Help Center article on the feature covers what isn't checked.